The Claude Code Analytics API, Anthropic's Admin API endpoint for daily Claude Code usage metrics, has a short freshness delay. Data typically appears within 1 hour after a user's activity completes. Responses contain only data that is older than 1 hour, and the cutoff exists so that pagination results stay consistent. Pagination here means fetching a large result in several requests, passing each response's `next_page` cursor to the following request until `has_more` is `false`.